There are two Console routes for changing which workspaces feed an OpenTelemetry destination on the Claude API. The narrow one handles a single workspace: an organization developer with Workspace Admin in it uses the row's **More actions** menu to add it to, or remove it from, a destination whose coverage is **Selected**. The full one opens the destination, changes its **Workspaces** section and ends with **Save**. Each starts from the settings page's **Workspace** filter, set to that workspace for the first route and to **All** for the second.